`client.organization.compliance_settings` reads and changes an organization's compliance settings in the Anthropic Python SDK. `retrieve()` takes no arguments and sends GET /v1/organizations/compliance_settings. `update(**params)` sends POST to the same path. Both methods return `OrganizationComplianceSettings`. In the example, `client` is the SDK client and `params` holds the update's keyword parameters.

```python
settings = client.organization.compliance_settings.retrieve()
settings = client.organization.compliance_settings.update(**params)
```